"How We Claude Code" is one of the workshops in Anthropic's GitHub repository anthropics/cwc-workshops, where it sits in the folder `how-we-claude-code/`. That repository collects materials from Code with Claude workshops run by Anthropic. The workshop's README labels it a workshop sample and states that it is not maintained and is not accepting contributions.